**Terms, organization use and links: decide them first**

A company with several Claude organizations has to say, for each one, whether it serves internal use or customer use, answering by how the organization is really used and applying the setup guide's definitions. It also has to pick the organizations that it will link or create, and choose whether it will accept the program's terms. On Claude Platform, these three decisions belong before the start of setup for Enterprise Frontier Safeguards (EFS), Anthropic's beta program for approved companies.